**Q: I've got Claude Code on two machines, one set up through WinGet and one through npm. What are the uninstall commands?**

Each install method has its own command, and the package names differ. On the machine where Claude Code came from WinGet, remove the package `Anthropic.ClaudeCode`:

```powershell
winget uninstall Anthropic.ClaudeCode
```

On the machine where it is a global npm package, remove `@anthropic-ai/claude-code` with the `-g` flag:

```bash
npm uninstall -g @anthropic-ai/claude-code
```

Match the command to the method used on that machine. Should `claude` still run after the uninstall, the likely explanation is a second installation of Claude Code or a leftover shell alias from an older installer, which you then need to find and remove.